Configuring Inference hooks, the Claude Enterprise feature that sends governed prompts to an external service for an allow or deny verdict, involves several tasks. The organization allows Inference hooks, then sets up and tests its AI security server, the HTTPS service that it or its security vendor operates. It also chooses what to check, decides how failures are handled, and enforces verdicts. Configuration requires the `organization:manage` permission in claude.ai, which only the Owner and Primary owner roles hold.